Client-side fallback is a Claude SDK feature, in beta, that retries a refused request on the next model in a list supplied by the developer. It is built as SDK middleware, meaning code that runs around each request the client sends. The developer configures it a single time, on the client object. From then on the SDK performs the retry internally, and the application's users receive an answer even though the app contains no retry code of its own.